To work out why a budget approval failed, Tomás, a contractor automating admin chores for a design agency, has been searching the whole raw response text for keywords. The approach is fragile, and he would rather read a single field.

That field exists. When the Claude API's Approve Spend Limit Increase Request endpoint (beta, `POST /v1/organizations/spend_limit_increase_requests/{spend_limit_increase_request_id}/approve`) fails with an endpoint-specific error code, the code is the value of `error.details.error_code` in the response body. It sits three levels deep: `error`, then `details`, then `error_code`. With the body saved to a file, he can extract it like this:

```bash
jq -r '.error.details.error_code' response.json
```

The one code specific to this endpoint is `sandbox_egress_restricted`, returned with HTTP status 403. General HTTP errors remain possible too, so Tomás also records the status of every failed call.